Some things a streaming handler learns concern the entire Claude reply: its metadata, why it stopped, and that it is complete. Other things concern one part of the reply, for example a passage of text or a tool call beginning, growing and finishing. The Claude Messages API, including its TypeScript SDK, keeps these two levels apart by event type. Whole-message information comes in `message_start`, `message_delta` and `message_stop`. Information about an individual content block, such as text or tool_use, comes in `content_block_start`, `content_block_delta` and `content_block_stop`.